`tool_choice` types `any` and `tool` request forced tool use, and Claude Sonnet 5.5 rejects both. A request to `claude-sonnet-5-5` that uses either type returns a 400 error. Because of this, an integration built for Claude Sonnet 5 that forces a tool call can break when its model is changed to Claude Sonnet 5.5.